The API credits that Claude Max, Ultra, and Team plans include have three exclusions: Claude Code, extra usage in the Claude apps, and every cloud platform. The cloud platform exclusion holds even when the subscriber uses the Claude Console with that platform. Claiming the credits also leaves the plan's usage limits in Claude and in Claude Code as they were.